**Memo to the engineer who maintains our Content Security Policy**

We are adding a "Link your Claude organization" button for Linked billing, a feature of Claude Platform OAuth. That service is in beta: its endpoints, parameters and behavior can change, and it might not be suitable for production use. This memo lists where the button touches our Content Security Policy (CSP).

**Logo.** The button is an `<a class="claude-button">` element, placed at the spot in the page where the button should appear. The Claude logo is inline SVG inside that element, so the button needs no Anthropic host in the CSP.

```html
<a class="claude-button" href="/claude/billing/link">
  <svg xmlns="http://www.w3.org/2000/svg" viewBox="0 0 24 24" width="20" height="20" aria-hidden="true">
    <path fill="#D97757" d="..."/> <!-- path data shortened -->
  </svg>
  Link your Claude organization
</a>
```

**Styles.** The button's CSS comes as a `<style>` block for the page's `<head>`. Please confirm whether our policy allows inline styles. If it does not, we will copy the block's rules into our style sheet.

**Forms.** This item matters only if the route that starts the approval needs a form submission, such as a `POST`. We would then swap the link for `<button type="submit" class="claude-button">`, with the same logo, words and styles, inside a form whose action is the route. The route redirects to `https://auth.claude.com`, so a policy with a `form-action` directive must list that host.

| Situation | Action |
| --- | --- |
| Showing the logo | No Anthropic host needed |
| Inline styles blocked | Move the rules to our style sheet |
| Form button and a `form-action` directive | Add `https://auth.claude.com` |